Adding an MCP server's name to a Claude Code allowlist sometimes changes nothing. The cause is that `allowedMcpServers` already holds a stricter entry for each transport type: at least one `serverUrl` pattern governing HTTP and SSE servers, and at least one `serverCommand` array governing stdio servers. Names count for a transport only while it has no stricter entry, so in such a list a `serverName` entry never matches. The server has to be allowed by its URL or its exact command.